View counts, click-through data, and downstream conversion and product-upgrade metrics each come from a different automated source in Zapier's influencer reporting: a web scraper, the Bitly API, and a Databricks warehouse, respectively. They all land in one Zapier Table, organized with one row per influencer investment. From there, a Zap converts the table to a JSON feed for a front end to read. According to Senior Manager of Influencer Marketing Matt Brown, this pipeline powers the influencer marketing dashboard he built with Claude Cowork.